**Gateway logs that a collector can sort by level**

Amara is a site reliability engineer. Her log collector decides whether a line is a warning or an error by reading a field, and the lines from her company's Claude apps gateway (the service that sits between developers and Claude) arrive without a level she can filter on. She has been maintaining a fragile pattern match to guess it.

Claude Code 2.1.319 (November 6, 2026) added an option to the Claude apps gateway for collectors like hers. She sets it for the gateway:

```
CLAUDE_GATEWAY_LOG_FORMAT=json
```

The gateway's operational log lines then come out as JSON with the fields `severity`, `time` and `message`. Amara points her collector at `severity` for the level and retires the pattern match for those lines.